"How Anthropic employees use Claude Tag," a post Anthropic published on August 28, 2026, describes the variety of marketing collateral that passes through the company's legal review queue. The items range from one-paragraph social copy to 2,500-word blog drafts. The queue also holds planning documents with a dozen-plus tabs, along with email series that have multiple variants across multiple touchpoints.